Nine tools, split six and three by name prefix, give Claude users their way into Ramp's corporate spend data. A name starting with `ramp_rate_`, such as `ramp_rate_compare_vendors`, marks one of the six tools for Ramp Rate (vendor adoption, pricing, and switching trends). A name starting with `ai_index_`, such as `ai_index_get_adoption`, marks one of the three for the AI Index (how businesses are spending on AI). All nine come from the Ramp Data MCP, listed in the Claude marketplace as the Ramp Data plugin.